**I'm new to tracing. I ran `provider.shutdown()` at the end of my notebook, went back to re-run my Claude SDK cells, and now there are no spans. What happened?**

That call does two things to the OpenTelemetry tracer provider that the Claude Python SDK emits its spans (a beta feature) into. It flushes the OTLP batch processor, if you added one, so the last batch reaches your backend. It also ends tracing for that process, which in a notebook means the kernel. Restart the kernel before re-running traced cells.

To push spans out while you keep working, flush instead:

```python
provider.force_flush()
```

Save `provider.shutdown()` for the end. In production, call it on exit so the final batch is exported.